**Q: My Agent Skill should run ESLint without the user installing it first. I personally like Bun. Can I just write `bunx` everywhere instead of `npx`?**

Only if the user's environment has Bun rather than Node.js. `bunx` ships with Bun and is a drop-in replacement for `npx` there:

```bash
bunx eslint@9 --fix .
```

For Node.js environments, write the one-off command in `SKILL.md` with `npx`. It ships with npm, which ships with Node.js, so no extra install is needed. `npx` downloads the package on demand, runs it and caches it for future use. The form `npx package@version` pins a version for reproducibility:

```bash
npx eslint@9 --fix .
npx create-vite@6 my-app
```

The deciding factor is the runtime in the environment where the skill will be used, so state that runtime as a prerequisite in `SKILL.md`.